The SumUp plugin for Claude guides developers through adding SumUp payment processing to apps across terminal and online checkout flows. Its marketplace listing states: "Every implementation includes failure handling strategies and validation test plans." By that description, both items accompany each integration built with the plugin, whichever integration path is chosen.